Before each quarterly check-in, an account manager at a fashion trend forecasting service emails the client's engineers to ask which storage buckets they have connected. Replies take days. The service's developer wants to answer the question from his own side.

Claude Platform offers that lookup for customer-held buckets under Enterprise Frontier Safeguards (EFS). An authenticated request to the Admin API lists a customer's registered buckets:

```
GET /v1/organizations/external_storage
```

The path doesn't say "bucket" because the Admin API's name for these buckets is External Storage. To narrow the list to one client, the developer adds the `user_profile_ids[]` filter with that client's user profile ID; the filter takes up to 10 IDs. With the call wired into the account manager's prep sheet, the registered buckets come from the API and the email is no longer needed.